**My boss pinged me asking who our biggest Claude spender was this month. We're on Enterprise. Quickest way to find out without building a report?**

Ask Analytics chat. It answers ad-hoc questions about Claude Enterprise usage in plain language, so you can type something like "who spent the most this month, and on which model?" and get the answer there. It's the surface to reach for when you have a one-off question that doesn't need a report. For your regular review of adoption and spend trends, use the analytics dashboard, and for feeding data into finance tooling, use the Analytics API.